**Q: Claude asked for two tools in one turn. Separate user message per result?**

No, use one message for all of them. When Claude returns several `tool_use` blocks (tool requests) in a turn through the Messages API, answer every one with a matching `tool_result` block, and put all of those blocks in the `content` list of a single message with `"role": "user"`. In Python, after appending Claude's reply as the assistant message:

```python
tool_calls = [block for block in response.content if block.type == "tool_use"]
MESSAGES.append(
    {
        "role": "user",
        "content": [
            {
                "type": "tool_result",
                "tool_use_id": tool_call.id,
                "content": process_tool_call(tool_call.name, tool_call.input),
            }
            for tool_call in tool_calls
        ],
    }
)
```

`process_tool_call` stands for your own function that runs the named tool and returns its output. The pattern stays the same when the turn holds only one call.